**Can I delete my header-injecting helper for deployment calls?**

*Our wrapper around the Anthropic SDK adds `managed-agents-2026-04-01` whenever we touch Claude Managed Agents deployments or vaults, because I thought only agent and session calls were handled. Is the wrapper redundant?*

For those calls, yes. Managed Agents is in beta, and the SDK sets `managed-agents-2026-04-01` automatically on six namespaces:

```
client.beta.agents.*
client.beta.environments.*
client.beta.sessions.*
client.beta.vaults.*
client.beta.deployments.*
client.beta.deployment_runs.*
```

Deployments, deployment runs and vaults are all in there. Two nearby namespaces behave differently. `client.beta.memory_stores.*` gets `agent-memory-2026-07-22` instead, and adding the Managed Agents value to it returns a 400. `client.beta.files` doesn't add the Managed Agents value, so a `files.list` call filtered by `scope_id` still needs it passed explicitly.